**Why new conversations open on the user's last choice**

Once a user of Claude Desktop on third-party (3P) selects another model or effort level, later conversations and sessions can begin from that selection in place of the configured default model and its starting effort level. From version 20.12914.0, a selection made on a project's page stays local, covering just the chats and tasks started on that page. This remembering of choices is what happens when the configuration doesn't set `alwaysStartWithDefaultModel`.